An MCP tunnel in Claude Enterprise lets an organization add a private Model Context Protocol (MCP) server as a custom connector. Once the connector exists, members of the organization can use that server from claude.ai. The tunnel works through a small stack of containers that runs in the organization's own network and connects out to Anthropic, carrying Claude's requests to the private server and its responses back.